**We want sentiment and quality scores on our support calls. How should we split the work between Zoom Scribe and our own code?**

Let `scribe` generate the transcripts and do the analysis yourself. That is the implementation rule in the Scribe skill of the partner-built Zoom plugin for Claude: `scribe`, Zoom's file/storage transcription service, is for transcript generation, while sentiment, classification, QA scoring and summarization belong in your own downstream pipeline. In your case, both the sentiment step and the quality scoring would run after Scribe, on the transcripts it produces. The rule has a third part, worded as "do not infer undocumented real-time or analytics endpoints from blog phrasing alone."